Versioning in Claude Managed Agents rests on one rule: the agent object is immutable per version. An agent is the stored definition of a model, a system prompt and tools, and each version of it stays as it was created. An update that changes the agent, such as a rewritten system prompt, creates a new version and leaves the existing one unedited. In the Ruby SDK's beta namespace, the change is made with `client.beta.agents.update`, and the `version` on the returned object reports the new version.